An IT administrator is writing a short internal guide on what colleagues can look up in their Consilio data through Claude. She needs an exact inventory of the available operations rather than a general description.

The Claude marketplace listing for Aurora, a read-only connector for Consilio engagement, document and other data, names four tools:

- `searchMatters`
- `searchWorkspaces`
- `searchDocuments`
- `searchTickets`

All four names begin with "search", consistent with Aurora being read-only. Three of them line up by name with tasks in Aurora's description: finding a matter by client or alpha-code, listing the workspaces inside a matter, and running a full-text search across documents. The fourth, `searchTickets`, completes the list. The administrator can copy these four identifiers into her guide as the set of tools that Aurora provides.